**For self-hosted Claude Managed Agents, I figured any reachable URL would do for the console address in alert emails. Is `http://cma.example.com/console` OK?**

That value breaks two rules. `console.url`, the address where people open the console on your server and the one that email alerts link to, must use `https`, and it must have no path. A valid value looks like this:

```yaml
console:
  url: https://cma.example.com
```

There is one exception to the `https` rule: plain `http` works when the host is a loopback address or `localhost`. A name like `cma.example.com` doesn't qualify. In your example, change the scheme to `https` and drop `/console` from the end. The matching environment variable is `CMA_CONSOLE__URL`, but Docker Compose and Kubernetes deployments put this value in the settings file.